**Q: Just confirming: Claude for Financial Advisors can't execute trades or shift client funds, correct?**

Correct. Anthropic's page for the Claude for Financial Advisors plugin states that Claude doesn't place trades or move money. The written work it produces is gated as well. Notes, emails and updates to your CRM (the system that holds client records) are drafted and then held until you, the advisor, approve them. A follow-up email or CRM entry prepared through the plugin waits for your sign-off.